**Three ways an eval score can mislead a hill-climb**

In the `/claude-api hillclimb` flow, a developer improves a Claude-powered app by alternating between code or prompt changes and runs of a fixed eval. Every decision rests on the score. An eval that merely executes has not yet earned trust, and optimizing a broken measurement does more harm than skipping the exercise, since the loop improves an artifact, reports success and delivers nothing. Three gaps between score and reality deserve attention before round 1.

The first lies between a proxy and the outcome. Suppose the goal is that a coding assistant's patches fix the reported bug, while the eval only checks that the assistant edited a relevant file. Editing the file is a behavior assumed to correlate with the fix. The eval should measure the fix itself. When the true outcome costs too much to measure each round, a behavioral proxy is acceptable on two conditions: it is declared as a proxy at the start, and the winning version is run once on the real eval at the end.

The second lies between first attempts and retries. Take 40 cases, of which 30 pass immediately and 4 more pass after the runner retries them. Counting eventual passes gives 85%. Strict per-attempt scoring, the default unless the user decides otherwise, treats the 4 as failures and gives 75%. Knowing which attempt's grade, transcript and usage the runner stores is therefore part of understanding the number.

The third lies between the sample graded and the sample read. A case's transcript and score have to come from one model call. Re-running the model to obtain a transcript while grading another sample leaves the developer analyzing output that never produced the score.